**Worked example: two emails, an unfinished course and a new job**

Priya took courses on anthropic.skilljar.com, Anthropic's old course site, under her personal email. At work she uses a company-managed Claude account with a different email, and she is about to leave the company.

Signed in to Claude Academy with the work account, she finds no banner for importing Skilljar progress. The banner shows only when course activity exists under the Claude account's email, and her activity is under the personal address. History can't be merged across emails, so she has two choices: create a free Claude account with her Skilljar email and import there, or pass the course quizzes in Academy to earn her badges again. She creates the free account and imports. Had the option been missing even with matching emails, she would have allowed up to two days for old-site activity to show up, checked Your learning and Settings again, and then used the support messenger in the corner of the page.

One Skilljar course is still unfinished. Priya could start it again in Academy, but she completes it on the old site instead, more than the required two days before the site closes. It shows as completed in Academy even though her import had already run.

Academy learning belongs to a Claude account, not to an email address, and no transfer option exists today. The history on Priya's personal account follows her to the next job. Courses she took on the company-managed account can't be moved, because account merging across different emails isn't supported, although the completion badges she shared from it remain verifiable at their public links.